For lessons on customizations, spending and measurement in a Claude Enterprise rollout, Claude Academy's course "Deploying Claude Enterprise with confidence" has five titles. "Governing customizations" stands alone in the Governance part. "Spend caps" and "Managing spend" are grouped under Spend. The pair "Visibility: what you can measure" and "Adoption signals" forms the part named Visibility.